Two developers at a marketing agency disagree over a line of code. Their Zoom app is an account-level OAuth app that the agency's office manager installed. One thinks the shortcut word for "the current person" is forbidden; the other thinks it is mandatory.

Both are mistaken. The API Architecture reference in the Zoom Plugin, a partner-built Claude plugin in Anthropic's knowledge-work-plugins repository, describes the `me` keyword, which substitutes for `userId` or `accountId` in Zoom REST API paths. In an account-level OAuth app, requests can use either `me` or a `userId`. What matters is whom `me` points to: it resolves to the user who installed the app, here the office manager. So `GET /v2/users/me` refers to her. The strict rules belong to other app types: user-level OAuth apps must use `me`, and Server-to-Server OAuth apps must not.